**Session budget checkpoints under async tools**

The session budget of a Claude Managed Agents (beta) session with async tools is checked by the server at two points. The first is before each model request. The second is when a script makes a call, where scripts are the short programs that the agent writes to run its tool calls while it continues other work. These checks happen only if a budget was set, which has to be done in the request that creates the session. Open work can continue at the cap, so list cost can still pass the budget.